Ninety-one is the tool count given in the Claude marketplace for a plugin that handles paid advertising through conversation. Those 91 tools cover researching keywords, creating campaigns, analyzing how campaigns perform and optimizing budgets, and all of them can be reached conversationally. The plugin with this toolset is Adspirer Ads Agent, listed as Adspirer.